**Trimming a record before handing it back to the agent**

Your code looks up a record with dozens of fields, and the agent needs just a few of them to decide what to do next. Passing everything back spends context and buries the useful parts. Send only the fields that inform Claude's next step, and identify the record by something stable and meaningful, like a slug or UUID, in place of an opaque internal reference. That is the design guidance for custom tool responses in Claude Managed Agents (beta): keep them high-signal.